**Q: Small Business plugin, contract-review skill: what Gmail search does it actually run?**

The contract-review skill in Anthropic's Small Business plugin tells Claude to call `search_threads`, a tool of the Gmail MCP connector, with a query aimed at recent emails that carry attachments. The query given in the skill's gmail-fetch.md reference file is:

```
Query: "has:attachment (contract OR agreement OR NDA OR MSA OR SOW) newer_than:14d"
```

Three parts make it up. `has:attachment` targets emails with an attached file, the group in parentheses accepts any one of five terms (contract, agreement, NDA, MSA or SOW), and `newer_than:14d` limits the search to the last 14 days.